**Q: Pipeline fails at Anthropic. I gather Claude Tag still pulls in the on-call person rather than handling it silently. Correct?**

Correct. Anthropic's data team runs observability loops, recurring Claude Tag tasks that monitor its pipelines and dashboards. As described in the team's August 13, 2026 article, when a pipeline fails Claude starts investigating, drafts a fix, and pings the person on call. The loops also cover metrics. If a KPI moves unexpectedly, Claude offers likely explanations, such as a holiday effect or an upstream data change, and checks them before anyone opens a dashboard.